Resuming work after the Claude Messages API pauses on a fresh summary takes a second request. In Python, the summary block is added to `messages` as an assistant turn, and the beta threshold compaction edit is sent again. The code below recognizes the pause by the `compaction` stop reason, a test that does not catch refusals.

```python
client = anthropic.Anthropic()
messages = [{"role": "user", "content": "Help me build a website"}]
response = client.beta.messages.create(
    betas=["compact-2026-01-12"],
    model="claude-opus-5-6",
    max_tokens=16000,
    messages=messages,
    context_management={
        "edits": [{"type": "compact_20260112", "pause_after_compaction": True}]
    },
)

if response.stop_reason == "compaction":
    messages.append({"role": "assistant", "content": response.content})
    response = client.beta.messages.create(
        betas=["compact-2026-01-12"],
        model="claude-opus-5-6",
        max_tokens=16000,
        messages=messages,
        context_management={"edits": [{"type": "compact_20260112"}]},
    )
```